Changing a color, a typeface, the layout or the timing of an animation after describing a motion graphic to Claude calls for fine control, and seeing a preview while editing shows how each change looks. According to a listing in the Claude marketplace, both are available, along with further adjustments, in the visual editor of the Stewdio plugin.